**Code scanning upload for the Claude Security GitHub Action**

The Claude Security GitHub Action can have its findings recorded as GitHub code scanning alerts. Add `security-events: write` to `permissions`, plus `actions: read` in the scheduled workflow, and place two steps after the action step. The first locates `CLAUDE-SECURITY-RESULTS.sarif` and the second uploads it. Both use `!cancelled()`, so they run even when the job fails on findings.

```yaml
      - name: Find the report
        id: claude-security-report
        # Runs even when the job fails on findings.
        if: ${{ !cancelled() }}
        run: |
          REPORT="$(cat "$RUNNER_TEMP/claude-security-report-dir" 2>/dev/null || true)"
          echo "sarif=${REPORT:+$REPORT/CLAUDE-SECURITY-RESULTS.sarif}" >> "$GITHUB_OUTPUT"

      - uses: github/codeql-action/upload-sarif@v4
        if: ${{ !cancelled() && steps.claude-security-report.outputs.sarif != '' }}
        with:
          sarif_file: ${{ steps.claude-security-report.outputs.sarif }}
```